**Incident review: agent output that went missing, then printed twice**

*Background.* A command-line tool written with the Anthropic Rust SDK printed the messages of a Claude Managed Agents session (beta). It read the session's server-sent events (SSE) stream like this:

```rust
let events = client.beta().sessions().events();
let mut stream = events.stream(&session.id).await?;
while let Some(event) = stream.try_next().await? {
    // print messages, answer tool calls
}
```

*First failure.* The tool sometimes exited with half an answer. A Managed Agents stream can be cut off in two ways before the turn is over: it can end, which makes the `while let` finish quietly, or `try_next()` can fail, which makes the `?` return early. Our code treated the first as completion and the second as fatal. Both call for the same recovery, which is to reopen the stream and catch up from the session's history.

*Second failure.* The initial patch called `events.stream(&session.id)` again and did nothing more. Output now had holes in it, because a newly opened stream delivers only later events. Whatever the agent emitted while we were disconnected never came through it.

*Third failure.* We then added a history read with `events.list(&session.id).auto_pager()`. The holes closed, but earlier messages appeared a second time, since the history also holds events the tool had processed before the drop.

*Fix.* The reconnect now has three parts:

1. Open the stream again with `events.stream(&session.id)`.
2. Read the history with `events.list(&session.id).auto_pager()`.
3. Skip each event whose ID has been handled.

The third part required new state. The tool records the ID of every event as it handles it and keeps that record across reconnects.